# How to set up Ship Your First Managed Agent

These steps prepare a laptop for the Ship Your First Managed Agent workshop, which lives in Anthropic's anthropics/cwc-workshops repository of Code with Claude workshop materials. It is a workshop sample, so it is unmaintained and closed to contributions.

## Before starting

Three things are required: Python 3.10+, Claude Code and an Anthropic API key. At a live workshop, the organiser hands out the key.

## Steps

Clone the repository, create a virtual environment, install the requirements, add the key, generate the log and start the app:

```bash
git clone https://github.com/anthropics/cwc-workshops
cd cwc-workshops/ship-your-first-managed-agent

python -m venv .venv
source .venv/bin/activate          # Windows: .venv\Scripts\activate

pip install -r requirements.txt
cp .env.example .env               # then put the ANTHROPIC_API_KEY in .env

python data/generate_log.py        # writes data/app.log (74k lines, not in git)
streamlit run app.py
```

The log file `data/app.log` is not in git, and `python data/generate_log.py` creates it.

## What to expect

The Streamlit app opens at `localhost:8501`. It is an on-call dashboard for a fictional e-commerce stack, and its Metrics, Logs and Deploys pages already work because they draw on mock data. The SRE Agent panel, present on every page, reads "agent offline". That message is the expected state after setup, since the workshop consists of bringing the panel online with Claude Managed Agents.

Next, open Claude Code in the same directory, in a second terminal.

## Timing

Allow for waiting once the parts begin. The workshop's `check.py` runs the real agent against the live API, so every check, and every question put to the agent, takes one to three minutes.